# Code review: a Python connector inventory script

This script uses the Python `requests` library against List Connectors in the beta Connectors API, which is available to Claude Enterprise organizations only. It reports on Connectors, the remote MCP servers that the organization has added.

```python
resp = requests.get(
    "https://api.anthropic.com/v1/organizations/connectors",
    headers=headers,  # includes anthropic-beta: ce-connectors-2026-09-16
).json()

for c in resp["data"]:
    print(c["created_by"]["email_address"])
    print(c["url"].split("/")[3])
    if c["updated_at"] > last_run:
        refresh_policies(c)
```

**1. Only one page is read.** The default page size is 20. Set `limit` (1 to 100), then send each non-null `next_page` back as the `page` parameter until the response returns null.

**2. `created_by` is not always a member.** It can be a `user_actor`, an `api_actor` for an Admin API key (with an `api_key_id` prefixed `apikey_`), or a `system_actor` for an automated Anthropic process. It can also be null: for a connector at the URL of one of Anthropic's default connectors that was added before 2026-07-01 UTC, or, rarely, for one added by an account that no longer exists. Even a `user_actor` has a null `name` and `email_address` after the person leaves the organization or deletes their account. Branch on `type` and handle each null.

**3. `url` has no path to extract.** The field holds only the origin, scheme://host[:port], and never the path or query. It is null when the stored URL has no publishable origin, which makes `.split` fail.

**4. `updated_at` misses policy edits.** It tracks changes to the connector's name, URL or other settings. Setting a tool restriction alone does not change it, so compare `tool_policies` directly. Likewise, `updated_by` is null until someone changes the connector's own settings, or when the last change was Anthropic's.